A host that keeps returning 401 to a Claude Code session, request after request, may point to a token problem at the self-hosted Agent Proxy. Two checks cover it: whether the client secret is still the current one, and whether the proxy's own machine has a direct path to the token URL. Both apply when the credential for that host is of the OAuth 2.0 client credentials type.